**Q: Any numbers on what Claude did for VinSolutions leads?**

Yes. Anthropic's case study on Cox Automotive reports that the company more than doubled consumer lead responses and test drive appointments through its VinSolutions CRM platform with Claude. The headline version of the figure is a "2x increase" in consumer lead responses and test drives. VinSolutions CRM is the Cox Automotive product that handles communication between dealers and consumers, and it uses Claude, accessed through Amazon Bedrock, to write personalized emails and texts based on real consumer shopping interests.